**Q: Someone pasted our MCP server's URL into Claude as a custom connector instead of using our directory listing. It's the same URL, so I figured Claude would pick up the client secret I gave the developer portal. Will it?**

It won't. A custom connector that someone adds with your server's URL never uses the client secret you entered in the developer portal, even when your listing uses Anthropic-held client credentials for that URL.

Enterprise Managed Auth is a similar exception. That feature connects an organization's users without a consent screen, and its sign-ins don't use the OAuth client you entered in the developer portal. Registering Claude for Enterprise Managed Auth sign-ins is covered by that feature's own prerequisites.